**Research and writing work with no codebase**

Ongoing work such as research or document writing can run as parallel cloud threads even when no repository is involved. Each thread has its own sandbox for writing and running code, and finished files arrive in the **Context** tab. Starting this way doesn't rule out repository work later, since a cloud thread can add a repository to itself for a task that needs one. This setup is a Claude Code project with no repository added, using the Projects public beta on Pro, Max, Ultra, Team, and Enterprise plans.